An IT administrator has isolated a Claude for Excel session that kept failing on a shared budget file, and she wants to contact whoever ran it. Her company uses Amazon Bedrock directly, without Claude account or Claude for Government sign-in, so the spans name no one.

Claude for M365 telemetry in a custom OpenTelemetry collector offers an indirect route:

1. Pick one of the session's completed `agent.stream` spans, which record model calls, and copy its `request_id`.
2. Look for the same message `id` in the logs of the service the add-in calls. That is the cloud provider when the add-in connects directly, as here, or the gateway when one is used.

The match names a person only if those logs record that `id` and identify each user. A gateway token shared by all users does not do this by itself.